A security reviewer evaluating Claude Desktop may want to read about its security architecture, its threat model, and its data flows. Documentation on all three topics exists for the Claude Desktop application and for Claude Desktop on 3P, in which inference goes through a configured provider such as Amazon Bedrock or Google Cloud's Agent Platform. The place to get it is https://trust.anthropic.com, the Anthropic Trust Center.